**Which Secret do I delete after the old MCP tunnel connect token is revoked? Claude Enterprise, two clusters: in one I create Secrets by hand, in the other a secrets tool writes the token.**

Delete an old Secret only in clusters where a new Secret was created for the new token. In your hand-managed cluster, that is the Secret whose name you recorded from `tunnel.connectTokenSecret` before you set the new name there. Do it after the Owner has revoked the old token.

The other cluster needs no deletion. With a secrets tool you keep the same Secret, have the tool write the new token into it, and restart the pods by changing `tunnel.tokenVersion`, so no old Secret is left behind.